**A workspace picker that cannot list anything**

A developer builds an internal admin tool with a dropdown of the company's workspaces on Claude Platform on AWS, the Anthropic-operated platform reached through an AWS account. In the tool's custom IAM policy, she put `aws-external-anthropic:ListWorkspaces` next to `GetWorkspace`, in a statement whose resource is `arn:aws:aws-external-anthropic:*:*:workspace/*`. The listing does not work.

`ListWorkspaces` is account-scoped: it applies to the account rather than to a single workspace. Specifying a workspace ARN on an account-scoped action has no effect. The action belongs in a separate Allow statement with `"Resource": "*"`:

```json
{
  "Effect": "Allow",
  "Action": ["aws-external-anthropic:ListWorkspaces", "sts:TagGetWebIdentityToken"],
  "Resource": "*"
}
```

`GetWorkspace` can stay in the workspace ARN statement. The statement above also carries one of the two AWS STS actions every caller needs. The other, `sts:GetWebIdentityToken`, must be granted too.